`POST /v1/organizations/rbac_groups/{rbac_group_id}/members` adds an organization member to a Claude Enterprise group through the Admin API. The person is identified by `user_id`, the Enterprise Admin API key needs the `write:rbac_groups` scope, and the response is an `rbac_group_member` object. Groups with `source_type: "scim"` reject the request with 400. The Python SDK method is `client.beta.organization.rbac_groups.members.add`:

```python
client = anthropic.Anthropic()

member = client.beta.organization.rbac_groups.members.add(
    "rbac_group_01UvWxYzAbCdEfGhIjKlMn", user_id="user_01AbCdEfGhIjKlMnOpQrSt"
)

print(f"user_id: {member.user_id}")
print(f"email: {member.email}")
```